**Pull request process for the Anthropic Terraform provider**

The pull request process for anthropics/terraform-provider-anthropic has six steps:

1. Fork the repository and create a branch from main.
2. Make the changes, following the project's code style guidelines.
3. Add or update tests as appropriate.
4. Update documentation if the change affects public APIs or user-facing behavior.
5. Run the test suite and confirm all tests pass.
6. Open a pull request with a clear description of the change and its motivation.